# Common Mix-Ups in Claude Managed Agents

Several terms in Claude Managed Agents, Anthropic's beta agent harness, are easy to confuse with a near neighbor. Four pairs follow.

## Bash or MCP server

Bash is built in and runs shell commands inside the sandbox, the place where a session executes. An MCP server reaches outward, connecting Claude to tools offered by an external provider. Compiling code calls for the first, and using a third party's tools calls for the second.

## Search or fetch

Web search looks for pages, while fetch retrieves the content at a URL. Both come built in. Domain limits are optional and take one of two forms: an allowlist of permitted domains or a blocklist of excluded ones.

## Cloud sandbox or self-hosted sandbox

The first is managed by Anthropic, and the second runs on infrastructure you control. Their entry requirements match. Each needs valid credentials, a beta header on every request (`anthropic-beta: managed-agents-2026-04-01` by default), and an organization without HIPAA readiness enabled. No beta application is involved. Switching to a self-hosted sandbox does not help an organization that has HIPAA readiness turned on, because the condition covers both types.

## HIPAA readiness or HIPAA eligibility

Readiness is something an organization has enabled or not, and it decides whether the sandboxes above can be used. Eligibility describes the product. No Managed Agents sub-feature is eligible for HIPAA, and the product is not currently eligible for HIPAA Business Associate Agreement (BAA) coverage, because it is stateful by design and stores session state server-side.